**Next-step routing in the claude-for-legal worker-classification skill**

The worker-classification skill in Anthropic's claude-for-legal repository ends its analysis with next steps that depend on the confirmed classification. A W-2 employee is sent on to another command, which reviews the offer letter, restrictive covenants and jurisdiction-specific requirements:

```
/employment-legal:hiring-review
```

A confirmed independent contractor needs no offer letter review, though the written agreement should reflect contractor-supporting terms before the engagement starts. For an agency or vendor structure, the company coordinates with that entity on the worker agreement, and no hiring review is needed.